The JSON override `{ "name": "web_fetch", "enabled": false }` disables one built-in tool of a Claude Managed Agents agent, and the C#, PHP and Java SDKs express such a `configs` entry through a dedicated type. C# sets the `Enabled` property in an initializer, PHP passes `enabled: false` to `with`, and Java hands a finished builder to `.addConfig`, with its calls elided here. All three rely on `BetaManagedAgentsWebFetchToolConfigParams`.

```csharp
new BetaManagedAgentsWebFetchToolConfigParams { Enabled = false }
```

```php
BetaManagedAgentsWebFetchToolConfigParams::with(enabled: false)
```

```java
.addConfig(BetaManagedAgentsWebFetchToolConfigParams.builder()...build())
```